Someone who only wants to read along and sit in on a Model Context Protocol (MCP) group's meetings, with limited say in discussion, is an Observer. Proposing agenda items and joining async votes are privileges of the Participant tier. Counting toward quorum, which applies only in Working Groups, comes with the WG Member tier, meant for sustained contributors who have shown expertise. Setting the agenda, facilitating and escalating define the Lead/Facilitator. These four participation levels are laid out in SEP-2149, a Final process proposal created 2025-01-15.